Suppose Q4 2025 closes at $8.2M in revenue against an $8.5M forecast, and the model's owner has to explain the miss to leadership. The owner needs the projections swapped for real results and wants to know how much of the gap came from customer count, how much from ARPU (average revenue per user) and how much from churn. Claude Academy offers this scenario as a follow-up prompt: ask Claude to update the spreadsheet model with actuals and break down the variance.